**Q: I'm new to this. If I hook my agent up to Dataiku using the Dataiku Headless plugin, what can it actually look at over there?**

According to its listing in the Claude plugin marketplace, Dataiku Headless lets a connected agent inspect five kinds of things in Dataiku: projects, datasets, recipes, ML, and agents. Note that the last item means agents on the Dataiku side, which your own agent can examine along with the rest. The inspection is done with what the listing calls "typed MCP tools", meaning tools exposed over MCP (Model Context Protocol) that have defined types. The plugin is made by Dataiku, and connecting an agent to Dataiku is its stated purpose.